# PayPal's Adoption of Claude Enterprise

PayPal runs one of the world's largest digital payments networks, serving hundreds of millions of consumers and merchants. It is also a globally regulated financial institution, so the technology it builds and ships has to meet a heightened and complex set of compliance requirements. PayPal's use of Claude in that setting is the subject of a customer case study on claude.com titled "Scaling AI for over 12K employees."

The figure in the title refers to active use. The case study reported more than 12,000 monthly active users of Claude Enterprise at PayPal, with employees working with Claude across three areas of the company: product, technology, and sales. Within the technology team, Claude Code was reported to be among the most-used AI tools. The wording is "among the most-used," which places Claude Code in a leading group without ranking it first.

PayPal's own account of how this adoption began appears in a quotation in the case study: "In 2025, we gave our employees access to the leading AI tools and let the results speak for themselves." The plural "tools" matters, because PayPal describes offering access to more than one AI tool during 2025.

The quotation goes on to name the evidence that PayPal found persuasive: "What tells me Claude has become a trusted collaborator at PayPal is that our people now turn to it as an everyday thought and execution partner." In PayPal's telling, the sign of trust was employees' habit of turning to Claude daily for both thinking and execution.